For a Google Cloud workload identity pool to work with Claude Tag's identity tokens, it needs to know who issues them and which claim identifies the caller. The issuer is `https://identity.anthropic.com/agents`. The caller is the token's subject, so `google.subject` is mapped to `assertion.sub`. Both settings belong to an OpenID Connect (OIDC) provider that you create in the pool. Because all Claude Tag organizations share that issuer, add an attribute condition checking the subject as well.